**Questions and Answers on the `product-legal` Feature Risk Assessment Skill**

*When does Anthropic's `feature-risk-assessment` skill apply?*
It lists five triggers. Two come from the launch review: a novel pattern absent from the company's risk calibration table, or a finding in the "usually blocks" category. The others are a general counsel (GC) or leadership request for more than a one-liner on "what's the risk here", a feature in an area of active regulatory attention (AI, children, biometric, health), and a worried person outside legal whom a structured answer would help. Without any trigger, the launch review suffices and no extra paperwork is produced.

*How many risks should appear?*
The skill tells Claude to aim for 2-5 distinct risks, "not 15". Each carries a Scenario, Who gets hurt, How likely, How bad if it happens, Existing mitigations, Gap, and Residual risk, the last judging whether what remains is acceptable or needs more.

*What makes a scenario specific enough?*
The skill rejects "data breach" in favor of wording like "the recommendation algo surfaces a user's sensitive category interest to someone who shouldn't see it because X." Low / Medium / High ratings for likelihood and severity need a reason, "Not just a vibes rating."

*Is another company's clean record a green light?*
No. It is useful but not dispositive, because regulators change priorities. After a bad outcome elsewhere, the skill asks what differed and whether it applies here.

*Can it read other matters?*
Only when `Cross-matter context` is `on`. `## Matter workspaces` in the practice-level CLAUDE.md is disabled by default for in-house users, who get practice-level context. When it is enabled with no active matter, the user runs `/product-legal:matter-workspace switch <slug>` or says `practice-level`. An active matter's `matter.md` is loaded, and outputs land in `~/.claude/plugins/config/claude-for-legal/product-legal/matters/<matter-slug>/`.